**How to connect email, calendar and chat for Anthropic's sales plugin**

The sales plugin in Anthropic's knowledge-work-plugins repository is installed with two commands:

```bash
claude plugin marketplace add anthropics/knowledge-work-plugins
claude plugin install sales@knowledge-work-plugins
```

1. **Find your tools among the included servers.** For email, the plugin includes Gmail and Microsoft 365 (Outlook). For calendar, it includes Google Calendar, Calendly and Microsoft 365 (Outlook). For chat, it includes Slack and Microsoft 365 (Teams).

2. **Involve an admin if you use Microsoft 365 or Salesforce.** Both connectors come with the plugin, and both need organization-level setup. People cannot sign in until an admin has enabled the connector in Claude. For Salesforce, that work includes setting up your organization's Salesforce app. After the connection is made, the skills treat these two like any other tool in their category.

3. **Connect the Google tools in Claude's connector settings.** Google Calendar, Gmail and Google Drive appear in the plugin's `.mcp.json` file, which pre-configures its MCP servers, but their entries have no URL. Claude's connector settings are where you connect them.

4. **Choose permissions on each connector.** What a connector may do is set on the connector itself, tool by tool, with three choices: allow, ask or block. The plugin's `CONNECTORS.md` file states that "The skills never go beyond those settings." For scheduled runs, the plugin's README gives recommended settings.